**Common misreadings of a preserved-thinking investigation**

Preserved thinking on the Claude API binds each `thinking` block to the conversation and the model that produced it. Claude Haiku 5.5 and Claude Fable 5.2 are among the models that have it. Four mistaken beliefs distort the migration report that documents the investigation.

**"The prefix check gives the same result on every model."** The prefix check compares the replayed conversation with the record in the block's `signature`. Its associated names are `prefix_mismatch_behavior` and `input_transformations`, and Anthropic documents its result for each model individually. Defaults differ by model and by surface, and an unset field can mean that the check is recorded and not applied.

**"The platform is a footnote."** Whether the opt-in controls are available is settled platform by platform. The report therefore leads with platform, model and enforcement status, next to scope, traffic classes and the quality bar.

**"All lost reasoning traces back to an edit."** A conversation routed to a model that cannot read its thinking produces `model_binding_mismatch`. Those conversations stay out of the causes table. They are reported separately, with the affected turns and a recommended routing decision.

**"Every cause ends in a code change."** A same-name tool definition change without the `inline-tools-2026-09-15` beta has no natural append-only form. For such shapes the team makes a decision and files it under "Causes measured and decided": what was measured, what it costs to keep the edit, and which setting, `"error"` or `"drop_block"`, was picked. Under either setting, log `input_transformations` or the 400s.